**Q: My simple prompt for turning questions into SQL with Claude already works. What should I try next to make it better?**

Add examples. The Claude Cookbook guide "Text to SQL with Claude" (September 23, 2024), which uses `claude-sonnet-5-5` through the Claude API, says that a basic prompt of instructions, schema and question works but becomes more effective with few-shot learning. Few-shot learning means including concrete input-output pairs in the prompt so that the model understands the task better. For Text to SQL, the input is a natural language question and the output is its SQL. One pair from the guide looks like this:

```text
User: Who is the oldest employee?
SQL: SELECT name, age FROM employees ORDER BY age DESC LIMIT 1;
```